**Install commands for the Claude Cookbook RAG notebook?**

The setup cell of the Claude Cookbook's Retrieval Augmented Generation (RAG) notebook, published July 2, 2024, installs seven Python packages with `%pip`:

```
%pip install anthropic
%pip install voyageai
%pip install pandas
%pip install numpy
%pip install matplotlib
%pip install seaborn
%pip install -U scikit-learn
```

Two details are easy to miss. The `scikit-learn` line is the only one that carries the `-U` flag, and `seaborn` is installed even though the guide's written list of libraries doesn't mention it. Beyond the packages, the notebook needs API keys from Anthropic and from Voyage AI.